A real estate agent wants an app that shows her ongoing Zoom conversations and lets her mark her most active clients and rooms as favorites. Her nephew, who is building it, looks for a scope with "star" in its name and finds none. The Zoom plugin in Anthropic's knowledge-work-plugins repository lists the granular OAuth scopes for the two Zoom Team Chat session endpoints:

| Endpoint | Scopes |
|---|---|
| Star or unstar a channel or contact user | `team_chat:update:chat_control`, `team_chat:update:chat_control:admin` |
| List a user's chat sessions | `team_chat:read:list_user_sessions`, `team_chat:read:list_user_sessions:admin` |

Starring falls under the resource name `chat_control`, and that one update scope handles both starring and unstarring, for channels and for contact users alike. The conversation list comes from the separate read scope. Both endpoints offer a plain scope and an `:admin` variant.